**Choosing the newest or a specific version of a skill**

To get a skill's most recent version from the Claude API's beta Skills API, end the request path with the word `latest`:

```
GET /v1/skills/{skill_id}/versions/latest
```

A version ID in the same position fetches that exact version. Addressing works differently when the `skills-2025-10-02` beta header is sent, because such requests refer to a version by a Unix epoch timestamp like "1759178010641129". In each case the last path segment is the string parameter named `version` of the Get Skill Version endpoint.